**Q: So after intake, the claude-for-legal international-expansion skill tells us whether to go with an EOR or set up an entity?**

It doesn't choose for you. Step 2 of the international-expansion skill in Anthropic's employment-legal plugin covers the choice between an EOR (employer of record) and the company's own legal entity, and its instruction to Claude is explicit: "Do not make this decision." Claude is told instead to work through the trade-off factors against the intake answers and produce a structured framing document. That document should be precise enough that the CFO and tax counsel can make the decision.